**Leaving a compromised agent nowhere to send data**

An attacker who hijacks an agent by planting instructions in something it reads (prompt injection) still needs a way to move data out. If outbound requests can reach only domains the organization picked, no attacker-controlled destination remains. Jason Clinton, Deputy CISO at Anthropic, builds a requirement on this point in his article "Zero risk isn't the job: a CISO's guide to agentic AI": route every outbound request from the agent's execution environment through a proxy that the environment can neither reconfigure nor bypass. The control is called egress allowlisting, and Clinton ranks it as the strongest defense against prompt injection.